**Can I pin the Claude Managed Agents sandbox images to exact digests, or is it tags only? And when would I touch `image.tag`?**

You can pin them. The release's notes list two digests. Put them in `image.dispatcherDigest` and `image.sandboxDigest` in the `cma-sandboxes` chart's settings file, and the Kubernetes cluster pulls exactly those images. Set both, since Helm refuses one image's digest without the other's. With the digests left out, the cluster pulls by the release's version tag.

`image.registry` and `image.tag` serve a different case: a cluster that pulls from a mirror or runs images you built. `image.registry` names the registry you pushed both images to. `image.tag` is needed only when their tag is not the release's version.